**The common fields of Claude Managed Agents session events**

Events in a Managed Agents session fall into two groups: persisted events and stream-only previews. Every persisted event has three fields in common. The `id` identifies it, the `type` says what kind of event it is, and `processed_at` is an ISO 8601 timestamp that is set when the event finishes processing.

The preview events, `event_start` and `event_delta`, appear only on the stream. They do not have that full set of fields. The `id` on a preview is the `id` of the event it is previewing.

The `processed_at` field needs care on events that your application sends to `POST /v1/sessions/{id}/events`. Such an event may wait in a queue behind earlier ones, and during that wait `processed_at` is `null`. A `user.message` with a `null` timestamp has simply not finished processing yet.

Three event types are exceptions:

- `user.define_outcome`
- `user.custom_tool_result`
- `user.tool_result`

These are processed on receipt, so the copy echoed back already has `processed_at` filled in.

You can look at these fields without code in the Console session viewer, available to Developers and Admins. The Events tab of its Inspector side panel presents raw events in the order the server holds them, with the JSON for each one, and its Deltas view shows messages that streamed during the time the page was open. The neighboring Session tab works at the level of the whole session, offering details, metadata, and a cumulative-cost chart measured against the budget.